**Returning tool output to Claude turn by turn in Python**

To let Claude call an application's tools repeatedly, the code must record each response, run any tools it requested and send the output back. With the Anthropic Python SDK, the response `r` is stored as `{"role": "assistant", "content": r.content}`. A response with no `tool_use` blocks ends the loop. When such blocks exist, each is answered by a `tool_result` block that carries its `id`, all inside a single user message:

```python
calls = [b for b in r.content if b.type == "tool_use"]
results = [
    {"type": "tool_result", "tool_use_id": tu.id, "content": execute_tool(tu.name, tu.input)}
    for tu in calls
]
messages.append({"role": "user", "content": results})
```

`execute_tool` is application code, and the pattern is a manual tool-use agent loop.